When conversation history, sandbox state and outputs from agent sessions are stored by you, the usual Zero Data Retention (ZDR) answer for Anthropic's beta Managed Agents product changes. Ordinarily the product is not eligible, since its sessions are stateful and keep that data server-side. A single case is excepted: self-hosted Claude Managed Agents under Legacy ZDR. That name refers to running the entire Managed Agents service on your infrastructure, which is a separate option from a self-hosted sandbox, where an environment places the agent's sandbox on infrastructure you control.